**Q: Will Claude Code behave better on Claude Opus 5.6 if I feed it the recommended snippets about progress updates and focused research?**

You don't need to add them. Claude Code builds its own requests and prompts, so the Claude Opus 5.6 prompt snippets aren't something you have to supply to it. Those patterns are written for applications that call the Claude API directly, where you author the system prompt and set the request parameters yourself.

An agent or service you wrote against the API is the place to use them, and only where you see the behavior that a pattern addresses. Claude Code can still help with that job: its `/claude-api` command can update your application's prompts for `claude-opus-5-6`.